`sessionID:` is the named argument through which `resources->delete()` learns which Claude Managed Agents session to detach from, in the Claude PHP SDK's beta `$client->beta->sessions->resources` service. Its positional argument is the resource ID, the `sesrsc_` value that `add` returned. The sibling methods `add()` and `list()` differ: for them the session ID is the first positional argument.

```php
$resources = $client->beta->sessions->resources;

$resource = $resources->add($session->id, type: 'file', fileID: $file->id);
$listed = $resources->list($session->id);
$resources->delete($resource->id, sessionID: $session->id);
```